**Mapping Claude's tool arguments onto my own Java class**

Q: Beta code of ours calls `.input(MyInput.class)` on tool use blocks. I expected the same on the non-beta client. Can I still get a typed object there?

A: You can, with a different call. In the Claude API Java SDK, the beta `BetaToolUseBlock` has `.input(MyInput.class)`, but the non-beta `ToolUseBlock` and `ServerToolUseBlock` have no `.input()` method at all. Read the arguments through `._input()` and convert them, either to a `Map` or to your class. For the typed conversion, `MyInput` must be a record or carry `@JsonProperty` on its fields.

```java
toolUse._input().convert(Map.class);
toolUse._input().convert(MyInput.class);
```